**Q: I'm listing agents with Terraform. Where can I see whether a workflow run's plan may define its own unsaved agents?**

In the `anthropic_beta_agents` data source of the Anthropic Terraform provider (`anthropics/anthropic`, in public beta), look at `items.multiagent.multiagent_20261001.workflows.enabled.inline_agents`. This read-only attribute says whether a workflow run's plan can define inline agents, which are agents that are not saved. It is an Attributes value rather than a Boolean, and it holds two nested attributes, `disabled` and `enabled`. The schema lists no fields under either of them. Saved agents that a run's plan can use appear separately, in the sibling list `predefined_agents`. Since the provider is beta pre-release software, Anthropic warns that there may be breaking changes that require configuration updates.